Midway through an agent's work on a wedding seating and venue plan, the couple adds twelve guests. The developer attaches the update as text behind the guest-list function's result, and the Claude API answers with a 400 `invalid_request_error`.

The previous response held a waiting web search, a server tool that the API runs after the application's own tools. Content placed after the `tool_result` blocks ends Claude's turn while that tool is still waiting, so the request fails. Hold the update, and keep continuing until a response's `stop_reason` is neither `tool_use` nor `pause_turn`, the value returned when a server-tool loop reaches its iteration limit. Then send it as a new user message in the same `messages` list, as in this Python code:

```python
if response.stop_reason not in ("tool_use", "pause_turn"):
    messages.append({"role": "assistant", "content": response.content})
    messages.append({"role": "user", "content": "We added twelve guests."})
```